**How to respond to a suspected environment key leak in self-hosted Managed Agents**

These steps apply to self-hosted sandboxes in Claude Managed Agents (beta). The worker is the process you run to claim work items and return results to sessions.

1. **Work out which credential the worker uses.** The environment service key, `ANTHROPIC_ENVIRONMENT_KEY`, authorizes polling an environment's work queue and submitting results. A deployment that uses Managed Agents through a cloud platform is different: its worker authenticates with that platform's credentials instead of the key. The remaining steps are for workers that use the key.

2. **Act on suspicion, without waiting for confirmation.** Anthropic can detect unusual usage patterns, yet it cannot tell that your key has been compromised. The decision to respond is yours.

3. **Revoke the key immediately.** Every request is checked for revocation, so the change applies on the worker's next call. Your own worker holds that key too, so be ready for step 4.

4. **Generate a replacement.** Do this right away, and keep the new key in a secrets manager. Environment files and sandbox images are the wrong places for it.

5. **Review the image yourself.** If you suspect the leak came from something inside your build, Anthropic cannot settle the question. It does not inspect the sandbox image or the runtime, and a supply-chain compromise in the image is invisible from its side.